**Why a one-hour watch stops after thirty minutes**

Tomás runs model-training jobs and has an agent, written with the Claude Agent SDK for Python, watching the job's log. One watch went quiet after five minutes. Another, which asked for a full hour, ended halfway through.

Both outcomes follow from `timeout_ms`, the optional deadline of the `Monitor` tool, which streams background events to Claude. The value is in milliseconds. When it is omitted, the default is 300000, or five minutes. The input accepts values up to 3600000, but the deadline actually applied is never more than 1800000, which is thirty minutes.

Each call also carries a `description`, a short string displayed in notifications. This input uses the longest effective deadline:

```python
{
    "command": "tail -f train.log",
    "description": "Training log",
    "timeout_ms": 1800000,
}
```

Tomás plans for thirty minutes per watch at most.